**`workflow_run.status_ended` also closes a pause**

`workflow_run.status_ended` should count as the end of a pause in any code that tracks paused dynamic workflow runs in Claude Managed Agents (beta). A run that ends while paused isn't given a `status_running` beforehand, so the ending is the only status change. Interrupting the session during a budget pause changes nothing in this tracking: the interrupt ends no run, and because the runs are paused already, no second `workflow_run.status_idle` is sent.